**Why does my thread sit and wait on `client.messages().create(params)`? I expected the Anthropic Java SDK to be non-blocking.**

The default client is synchronous. An `AnthropicClient` from `AnthropicOkHttpClient.fromEnv()` returns a `Message` directly from `messages().create(params)`. To get asynchronous execution from that same client, insert `async()` into the call chain. The result becomes a `CompletableFuture<Message>`:

```java
AnthropicClient client = AnthropicOkHttpClient.fromEnv();

MessageCreateParams params = MessageCreateParams.builder()
    .maxTokens(1024L)
    .addUserMessage("Hello, Claude")
    .model(Model.CLAUDE_OPUS_5_6)
    .build();

CompletableFuture<Message> message = client.async().messages().create(params);
```

The request parameters are built exactly as they are for a synchronous call, and you don't need a second client. Let async calls finish before closing the client, or one can fail with `RejectedExecutionException`.